**What messages can come back after adding a key on Claude Enterprise, and does the key cover our older data as well?**

Clicking **Add** for a customer-managed encryption key (CMEK) on Claude Enterprise starts a check that can run for up to 30 seconds. It ends in one of two ways. **Encryption key configured.** means the key was added, and you finish by clicking **Done**. **The encryption key couldn't be added.** means you need to find the cause and retry.

As for coverage, the key protects data written from that point on. After a successful add, tell your users which features changed, since adding the key turns off or changes some features for everyone in the organization.